**Scheduled task runs in project threads**

In a project, a run of a Claude Code cloud scheduled task (formerly a routine, in research preview) can continue an existing thread rather than start a new session. Such a run keeps whatever permission mode the thread is in at the time. This differs from a run that starts a new session on Anthropic's cloud, which begins in auto mode, where a classifier model allows or blocks actions, unless auto mode is unavailable.